**Q: Zoom QSS data only lasts about a month, right?**

Right, according to the Zoom plugin for Claude in Anthropic's `anthropics/knowledge-work-plugins` repository. The data retention notes in its usage reporting guide say that QSS, which the guide glosses as Quality of Service, is available for 30 days. The guide lists QSS separately from its other two retention periods: meeting and webinar reports are available for 12 months, and participant reports for 1 month after the meeting ends. The 12-month period therefore does not cover QSS data.